**Q: I'm new to plugins and still figuring out what triggers what. In roselabs' Deid plugin for Claude, what kind of request is the lowercase deid part meant for?**

The description of the deid component names the requests it is meant for. One is a request to work on the document that is open in the Deid application, the Mac application that the plugin requires. Another is a request to de-identify a file before working on it. In this plugin, names and other personal information are replaced by placeholders on your computer before Claude is given the text. More broadly, deid is described as the component for working, through the Deid application, on a document that holds personal information.